A configuration warning in main.log is what Claude Desktop on 3P produces when an organization outside the Required organization list signs in with Claude Console and enforcement is off or unset; the sign-in itself succeeds. With enforcement on, that sign-in cannot start chats, tasks or Code, and every launch renews the saved sign-in with Anthropic, with a failed renewal leaving no session able to start. The switch is `enforceConsoleSignInOrgList`, an MDM-profile key for profiles that set `forceLoginOrgUUID` with the Anthropic (Claude API) provider.